**I wanted to translate workflow phase titles with a lookup table. Is there a fixed list of names that Anthropic uses?**

There's no fixed list to key on. In Claude Managed Agents (beta), the agent writes each workflow (a program that runs other agents), and the `name` and `description` of the run and of its phases are text that the model wrote. They can reuse words from your request, so a prompt about contracts may produce a phase called "Read the contracts". A run's `name` has a second possible origin: the server can assign it.

Treat these values as free text for display. If you work in the C# or Go SDK, the fields are capitalized as `Name` and `Description`, matching `Phases`, `ID` and `Result`.